User, assistant, user: that turn order lets one Claude Messages API request carry citable content from two places. The opening turn holds a pre-fetched result and the question, the middle turn records the tool call, and the last turn returns a second result. In the Anthropic Python SDK, four types from `anthropic.types` build these blocks before `client.messages.create` sends them.

```python
from anthropic.types import (
    SearchResultBlockParam,
    TextBlockParam,
    ToolResultBlockParam,
    ToolUseBlockParam,
)

client = Anthropic()

knowledge_base_tool = {
    "name": "search_knowledge_base",
    "description": "Search the company knowledge base for information",
    "input_schema": {
        "type": "object",
        "properties": {"query": {"type": "string", "description": "The search query"}},
        "required": ["query"],
    },
}

quickstart = SearchResultBlockParam(
    type="search_result",
    source="https://docs.company.com/quickstart",
    title="Getting Started Guide",
    content=[TextBlockParam(type="text", text="Generate an API key from the dashboard.")],
    citations={"enabled": True},
)
limits = SearchResultBlockParam(
    type="search_result",
    source="https://docs.company.com/api-guide",
    title="API Documentation",
    content=[TextBlockParam(type="text", text="The API allows 1000 requests per hour per key.")],
    citations={"enabled": True},
)
question = TextBlockParam(type="text", text="How do I get a key, and what is the rate limit?")
call = ToolUseBlockParam(
    type="tool_use",
    id="toolu_01A09q90qw90lq917835lq9",
    name="search_knowledge_base",
    input={"query": "API rate limits"},
)
result = ToolResultBlockParam(
    type="tool_result",
    tool_use_id="toolu_01A09q90qw90lq917835lq9",
    content=[limits],
)

response = client.messages.create(
    model="claude-opus-5-6",
    max_tokens=1024,
    tools=[knowledge_base_tool],
    messages=[
        {"role": "user", "content": [quickstart, question]},
        {"role": "assistant", "content": [call]},
        {"role": "user", "content": [result]},
    ],
)
```